An HTTP 400 response to an attempt at re-enabling a disabled Claude API key can carry either of two endpoint-specific codes, so the status alone does not tell them apart. For the beta organization API's Enable API Key call (`POST /v1/organizations/api_keys/{api_key_id}/enable`), the field to check is `error.details.error_code`. The two codes paired with status 400 are `workspace_api_key_limit_exceeded` and `org_api_key_limit_exceeded`.